**Writing the boot sequence for a Claude-backed web service. Where does the cache preload belong relative to accepting traffic?**

It goes first. Send the pre-warm request, a Messages API call with `max_tokens: 0`, when the application starts or on a scheduled interval. Let it complete, and only then send real user requests, which find the system-prompt prefix already cached. In the Python SDK:

```python
client = anthropic.Anthropic()
SYSTEM_PROMPT = [{"type": "text", "text": "...long system prompt",
                  "cache_control": {"type": "ephemeral"}}]

client.messages.create(
    model="claude-opus-5-6",
    max_tokens=0,
    system=SYSTEM_PROMPT,
    messages=[{"role": "user", "content": "warmup"}],
)
# Send real user requests with the same SYSTEM_PROMPT from here on.
```

The pre-warm is charged as a cache write if the prefix wasn't cached already, and the entry's lifetime (5 minutes by default) still applies.